A third-, fourth- or fifth-grade English language arts lesson can move through six phases in order: Launch, Close Reading, Discussion, Vocabulary, Writing Task and Exit Ticket. This sequence is a typical pattern, meant to be scaled to fit the teacher's request. It is the arc for the "Transitional Comprehension" grade band in `references/ela.md`, the ELA reference file of the `k12-lesson-plan-creation` skill, which Anthropic publishes in its `anthropics/k12-teacher-skills` repository.